**Input to the canva-creator worked example**

The canva-creator skill's worked example, part of Anthropic's small-business plugin, starts from a brief that the content-strategy skill produced and the business owner approved. For the sample boutique Bloom & Thread, the brief says what to push hard (linen summer dresses), what to hold steady (accessories) and which seasonal opportunity is coming (a back-to-school transition with an Aug 15 pivot). It also gives the offer, the channels, the posting cadence and the brand voice.